While following Claude Academy's Introduction to Model Context Protocol course, Ingrid types `/format plan.md` into the example command-line interface (CLI). She is puzzled, because she supplied only a file name and never pasted the file's text. How will Claude see what is in the document?

The command uses a Model Context Protocol (MCP) prompt, a server-defined set of messages, here named "format". After she selects a document, the system sends the complete prompt to Claude. That prompt carries two things: the formatting instructions and the document ID. Claude then uses the available tools to fetch the document's content and process it. In this CLI, the prompt identifies the document and the tools retrieve it.